The child thread limit in Claude Managed Agents (beta) is 25 per session. Child threads are the threads besides the primary one, such as those in which subagents work on tasks from the coordinator. Idle child threads count toward the 25 until they are archived. Two kinds are exempt: threads of an advisor, which the agent consults mid-turn, and the threads of a dynamic workflow run.